**Getting both meaning and exact keywords into RAG retrieval**

Vector embeddings give a search system semantic understanding, while BM25 gives it exact keyword matching. A developer building retrieval-augmented generation (RAG) with Claude on Google Cloud's Vertex AI does not have to pick one. Once semantic search and lexical search each work independently, the next step is to send the question through both and merge what they find. Doing so improves accuracy and holds up better over varied query types than using a single method. The Claude Academy course on Vertex AI calls this hybrid design a multi-index RAG pipeline.